# Where each check runs when Claude's browser is remote

In the Claude SDK browser toolset (beta, Python and TypeScript), a *remote browser* is any browser that shares no filesystem with the process running the SDK. A browser in a different container qualifies, as does one you reach at a DevTools URL or rent from a hosted browser service. Remoteness leaves some safeguards working and makes others ineffective.

| Safeguard | With a remote browser |
|---|---|
| URL policy | Still runs in your process |
| Request interception | Still runs in your process |
| `confirm` approval callable | Still runs in your process |
| `BetaLocalFilePolicy` (TypeScript: `BetaNodeFilePolicy`) | Checks the SDK process's filesystem, so it gives no protection |
| Your egress policy | Doesn't apply to a hosted browser |

**Files.** A `BetaFilePolicy` has two jobs: it vets the paths and document IDs of every upload, and it decides whether Claude sees a download's path. The shipped implementation inspects the filesystem of the SDK's process, but a remote browser reads and writes a filesystem of its own. The SDK has no way to detect the mismatch. Keep `file_upload` disabled unless your driver brings its own `BetaFilePolicy` that checks upload paths where the browser runs. Downloads should be refused unless the browser's own host has the confined download setup.

**Network.** Egress means the browser's outbound connections. For a hosted browser, the provider controls both egress and host isolation. That leaves the driver's request hook as your single check on what the browser requests, so learn which addresses the browser's network can reach.